Readers of an interactive-fiction app are seeing braces and field names where the narrator's prose should be. The Go backend follows a Claude Managed Agents session and forwards each event formatted with `%v`.

What the agent says has a dedicated event type in the Anthropic Go SDK: `anthropic.BetaManagedAgentsAgentMessageEvent`. Its `Content` field is a list of blocks, not a single string, so the code ranges over it and reads `Text` from every block. The typed event is obtained by switching on `AsAny()`.

```go
// stream comes from client.Beta.Sessions.Events.StreamEvents
for stream.Next() {
    current := stream.Current()
    switch event := current.AsAny().(type) {
    case anthropic.BetaManagedAgentsAgentMessageEvent:
        for _, block := range event.Content {
            fmt.Print(block.Text)
        }
    }
}
```

For the app, replace `fmt.Print` with a write to the reader's connection. Tool use, errors and status changes come as other event types and can be handled in separate cases.